Summer interns at a landscape-design firm left in August. In October, a developer writing the program's retrospective looks them up among the members of the firm's Claude Enterprise organization and finds none of them.

That result is expected. The Compliance API's List organization users endpoint (`GET /v1/compliance/organizations/{org_uuid}/users`) shows a person only while they are an active member. A removed user drops off the list immediately, so the endpoint cannot reveal former members.

What the interns did is still reachable. Their historical activity remains queryable through the Activity Feed for the full retention window, indexed by the same `user_...` ID they had as members, and the feed's `actor_ids[]` filter accepts those IDs. For next summer, the developer can save each intern's `id` with their name while they are still listed.